**Whose name is on the logs when Claude Tag uses a member's personal connector?**

The member's. Everything Claude does through a user's personal connector, meaning a tool connected to that user's own Claude account, appears in that tool's own log under the user's account. Direct-message work with Claude is recorded the same way. The Slack channel's own work is kept apart and stays under the channel's service account, which Anthropic describes as "the one your security team already follows." Activity through your Google Drive connector, for instance, shows up in that tool's log under your account.